**`BesidePrompt` render site in Claude Code**

`BesidePrompt` is the render site where a Claude Code mod keeps a short status in view beside the prompt, at the bottom right of the terminal. A mod draws there with a `ui.render` hook filtered on `{ component: 'BesidePrompt' }`, and the status has to stay within `e.props.maxColumns` columns. The site requires Claude Code v2.1.331 or later. In the terminal it also requires fullscreen rendering, which this command at the Claude Code prompt turns on:

```text
/tui fullscreen
```